Results for a fantasy-football helper arrive late on match day, often after the agent has already started working on a user's lineup. The developer's fix so far is to throw the session away and start over with the fresh statistics attached.

Restarting is unnecessary. Claude Managed Agents (beta, header `managed-agents-2026-04-01`) has a session resources API that adds or removes files after a session exists. Once the new statistics are uploaded through the Files API as `file`, the Python call is:

```python
resource = client.beta.sessions.resources.add(
    session.id,
    type="file",
    file_id=file.id,
)
print(resource.id)  # "sesrsc_01ABC..."
```

The returned resource has an `id` of its own, starting with `sesrsc_` in this example. That value, and not the uploaded file's ID, is what a later delete takes, so the helper stores it in case the statistics must be removed again. A session holds up to 500 files.